Claude API usage keeps going past a plan's credit allowance when the linked Claude Console organization has another way to pay. Purchased credits or auto-reload take over as the funding, and an organization that Anthropic sales invoices sees the additional usage billed in the normal way. These outcomes apply once the monthly API credits of a Max, Ultra, or Team plan are exhausted.